**Workspace, account, project or subscription: what does ZDR attach to on each platform?**

*We run Claude in several clouds and I need one list for offering zero data retention to our customers.*

The unit that zero data retention (ZDR) for your customers (end customers) covers changes with the platform:

| Platform | ZDR scope |
| --- | --- |
| Claude Platform | A workspace |
| Claude Platform on AWS | A workspace |
| Claude Models on Google Cloud (Anthropic managed) | A workspace |
| Amazon Bedrock | A whole AWS account |
| Claude Models on Google Cloud (Google managed) | Can cover a whole Google Cloud project |
| Microsoft Foundry | Can cover the whole subscription |

Watch the similar names: Claude Platform on AWS is scoped by workspace, while Amazon Bedrock is scoped by AWS account.